# Review of a rollout checklist for Claude for Outlook

An IT administrator drafted this checklist for deploying the Claude for Outlook add-in from its manifest file:

```
1. Admin Center > upload the manifest
2. Assign to everyone
3. Finish deployment
4. Done
```

**Line 1 is too vague.** Write out the path: Microsoft 365 Admin Center (admin.microsoft.com), Settings, Integrated apps, Upload custom apps, Office Add-in, then the option to upload a manifest file from your device.

**Line 2 hides a choice.** The entire organization is one of four deployment scopes. The others are specific people, specific groups, and just yourself for testing.

**Line 4 skips a step.** After Finish deployment, the administrator completes Microsoft Graph admin consent. Triage, search, free/busy lookups, and other features that look beyond the open email need a one-time approval to read the mailbox.

**Nothing covers requests from users.** Two kinds can arrive, and they call for different actions.

- *A link.* The user's setup screen said "Your admin needs to approve access", and they selected "Copy link for your admin". The Microsoft 365 administrator approves, and the user then selects "I've been approved".
- *A text request.* The screen said "Your admin needs to grant you access", which appears when the organization requires each person to be assigned to Claude and this user is not. They selected "Copy request for your admin". The administrator assigns them, and the user then selects "I've been assigned".

The revised checklist adds the consent step and one line for each request type.